**`tags.retrieve` and the form of its response**

`tags.retrieve`, under `client.beta.organization.apps.projects` in the Python SDK, takes a claude.ai project's ID and returns its Claude Enterprise project tags through the beta Admin API. It serves to verify a change or to inspect a project ahead of one. The result is a `project_tags` object, the same form that setting tags returns, with `tags` equal to `{}` when the project has none.

```python
import anthropic

client = anthropic.Anthropic()

project_tags = client.beta.organization.apps.projects.tags.retrieve(
    "claude_proj_01KGp4eZNug9ri4kE35RSppq"
)

for key, value in project_tags.tags.items():
    print(f"{key}: {value}")
```